An application that sends a message to a Claude Managed Agents session and connects to the event stream afterward does not receive, on that stream, any event that happened before the connection. A session's stream carries nothing from earlier than the moment it opened. Reversing the order closes the gap: in the PHP SDK, call `$client->beta->sessions->events->streamStream()` before calling `$client->beta->sessions->events->send()` with the `user.message` event. This ordering is known as the stream-first pattern.